# Troubleshooting: a Claude Code plugin can't find its bundled script

## A command that Claude runs has no `CLAUDE_PLUGIN_ROOT`

**Cause:** The Bash tool's commands don't have `CLAUDE_PLUGIN_ROOT`, `CLAUDE_PLUGIN_DATA`, or `CLAUDE_PROJECT_DIR` in their environment. That holds in a subagent as well as in the main session.

**Fix:** Write the reference in the Markdown body of the skill, command, or agent. Claude Code replaces it with the real path as it loads the content:

```markdown
Format the files by running the script at ${CLAUDE_PLUGIN_ROOT}/scripts/format.sh.
```

**Alternative:** Put the executable in the plugin's `bin/` directory. While the plugin is enabled, those files are on the Bash tool's `PATH`, so Claude can call one by its bare name, such as `deploy-tool`. The cost is reach: claude.ai and Cowork won't install a plugin containing `bin/`, and distributing it through claude.ai organization settings doesn't change that.

## A monitor script looks for the variable and doesn't find it

**Cause:** Claude Code doesn't export the path variables to monitor processes.

**Fix:** Place the `${...}` reference in the monitor's `command` field. It resolves at any position in that string, so the path can be handed to the script there.

## The script fails only when the install path contains a space

**Cause:** The substituted path didn't stay a single argument.

**Fix:** In monitor commands and shell-form hooks, whose command string goes to a shell, surround the variable with double quotes. For a hook you can instead use exec form with `args`, which passes each path as one argument without any quoting.